**Decision guide: what to bring to Claude 3D Builds and what to take away**

Claude 3D Builds, Anthropic's beta feature in which Claude designs 3D models of objects to be made, offers choices at both ends of a project.

**Confirm access first.** According to Anthropic's announcement of Dec 21, 2026, the beta is open to Pro, Max, and Ultra plans. It runs on the web, in the desktop app, on iOS, and on Android.

**Choose a starting input.** The "Design it" stage can begin from any of the following:

- a description, if the idea exists only in words
- a photo or a sketch, if there is a picture to work from
- a CAD (computer-aided design) file, if a model already exists

Whichever input is used, there are two ways to edit the result. The user can ask Claude to change the model, or can adjust it personally.

**Choose an output.** The "Build it" stage provides parts along with step-by-step instructions, and the right export depends on what happens next.

| Next step | What Claude 3D Builds offers |
|---|---|
| 3D printing | STL or 3MF file |
| Working in other CAD software | STEP file |
| Building with other materials | Help from Claude, including printable templates |

A person heading to a 3D printer therefore has two formats to pick from, while STEP is the format Anthropic names for other CAD programs.